# Worked example: moving a WSL team's Claude Desktop from Amazon Bedrock to Claude Platform on AWS

A team's Windows laptops run Claude Desktop on 3P, and the developers open Code sessions in Windows Subsystem for Linux (WSL). The administrator changes **Inference provider** from Amazon Bedrock to **Claude Platform on AWS**, chooses AWS sign-in, gives the reused role this provider's policy, and clicks **Test connection** after each fix.

**First attempt: the host isn't found.** That result points to the spelling of the region. **Workspace region** has a typo, which the administrator corrects.

**Second attempt: HTTP 400.** The item to check is whether the workspace ID is complete. The pasted `wrkspc_` value was cut short, so the full ID is copied again from the AWS Console. An HTTP 401 would have called for different checks: that the key is current and that the region is the workspace's own.

**Third attempt: HTTP 404 naming the model.** The **Models** list still holds an Amazon Bedrock ID. Claude Platform on AWS uses Claude API model IDs, so the entry becomes `claude-sonnet-5-5`, and the test passes.

**First WSL session: it won't start on one laptop.** That device has a Claude Desktop version older than 20.10192.0, and such versions can refuse to start WSL Code sessions. From 20.10192.0, these sessions work with AWS sign-in as long as the WSL distribution mounts the Windows drive. Mounting is the default, so the administrator confirms that it is still in place and updates the app.